Local file access, subagents, long-running work and scheduled tasks are four capabilities that Anthropic counts among the core ones of its knowledge work agent, Claude Cowork. Readers who want them explained, along with how the agent differs from conversational AI tools that answer questions, can find that in Anthropic's getting-started document of June 5, 2026, "The Claude Cowork product guide."